Whether an email draft's tone suits a user's earlier messages is a matter of fuzzy rules, and an email agent could hand that question to a separate subagent. Anthropic, writing about the Claude Agent SDK on September 29, 2025, gives this technique a qualified endorsement. It is "generally not a very robust method," its latency tradeoffs can be heavy, and it helps in applications where any performance gain justifies the cost. The technique, in which a second language model assesses the agent's output, is known as LLM as a judge.